**Decision guide: filling the account fields of a Tres Finance ERP rule**

An ERP rule on the Tres Finance platform assigns transactions to accounts. The tres-erp-rule-suggestions skill in the TRES Finance plugin drafts rules in rules.json and applies them through an `upsertRule` input. These questions settle the account side.

**One gain/loss account or two?** The user decides. The skill observes that users may prefer a single combined Realized Gain/Loss account, typically of type `other_expense`, over separate accounts for gains and losses. Claude is told always to raise the question during gap analysis.

**What is each field called in upsertRule?**

| rules.json | upsertRule |
|---|---|
| `inventory_account` | `inventory` |
| `income_account` | `income` |
| `expense_account` | `expense` |
| `fee_account` | `fee` |
| `gain_account` | `gain` |
| `loss_account` | `loss` |
| `unrealized_gain_loss_account` | `unrealizedGainLoss` |

All of these sit under `accounts` in both formats.

**Is the account's UUID enough?** It is in rules.json, where an assignment reads `accounts.inventory_account: "uuid"`. In upsertRule the same assignment is an object, `accounts.inventory: {"name": "...", "value": "uuid", "type": "..."}`, enriched from `erp.allAccounts`. The other six fields get identical enrichment.

**What if the rule does not set a field?** An unused account field should be null. The filter side has a different convention: the skill says all unused filter fields should be empty arrays. A rule that sets only income and expense accounts would therefore carry null for `inventory`, `fee`, `gain`, `loss` and `unrealizedGainLoss`.